**Q: What is a "Server Card" in MCP? Is it just another name for the Registry?**

They are handled by two separate working groups. In the Model Context Protocol (MCP), a Server Card is a standardized document for discovering MCP servers, and the Server Card working group focuses on discovery through that document. Its leads are David Soria Parra and Sam Morrow Drums, and its Discord channel is `#server-card-wg`. The Registry working group is a different body that builds and maintains the official MCP Registry and its server metadata ecosystem. For discussion of the Server Card document itself, `#server-card-wg` is the channel to use.